A Slack Connect channel is shared with another company, and where Claude Tag answers in one, its instructions and everything Claude Tag can use there should be treated as available to that company. Their people can read the replies. They can also ask for help with Claude Tag's connectors there, unless the organization is on an Enterprise plan with `Who can tag Claude` set to `Only roles with Claude Tag access`. Before turning Claude Tag on in such a channel, or sharing a channel where it is already on, check the bundles on the channel's page and remove the channel from unwanted ones.